A junior developer opens a generated codebase and wants to know where the data types used across the app are defined, and which libraries draw the buttons, charts and draggable items.

The codebase is Canopy, the app built by the agent in anthropics/riv2025-long-horizon-coding-agent-demo, the archived re:Invent 2025 demo. Shared types come from Zod schemas in the `shared/` package, which the onboarding guide marks as the source of truth, so that package is where he should look first. Bundling is done by esbuild, invoked through the CDK `NodejsFunction`. For the interface, components come from shadcn/ui, Radix UI and lucide-react. Drag and drop uses @dnd-kit, and charts use Recharts.